A command-line story generator prints text as it arrives, and its author also wants to log how many tokens each story took. He has been gluing the fragments into a string and guessing the count from its length.

The Claude TypeScript SDK assembles the complete message for him. After iterating over a stream created with `client.messages.stream({...})`, he awaits `stream.finalMessage()`, and the returned message includes usage such as `usage.output_tokens`.

```typescript
const stream = client.messages.stream({
  model: "claude-opus-5-6",
  max_tokens: 64000,
  messages: [{ role: "user", content: "Write a story" }],
});

for await (const event of stream) {
  if (event.type === "content_block_delta" && event.delta.type === "text_delta") {
    process.stdout.write(event.delta.text);
  }
}

const finalMessage = await stream.finalMessage();
console.log(`Tokens used: ${finalMessage.usage.output_tokens}`);
```

The reader still sees live output, and the log gets a reported number in place of an estimate.